Two engineers maintain sibling tools, one in TypeScript and one in Python, that let Claude read documents from a shared folder. They want matching helpers that refuse any path landing outside that folder.

The security reference of the `build-mcpb` skill, in Anthropic's `mcp-server-dev` plugin, supplies both for local MCP servers. Each resolves the joined path first and then confirms it is still inside the root, since a text check for `..` misses encoded and symlink-based escapes.

```typescript
import { resolve, relative, isAbsolute } from "node:path";

function safeJoin(root: string, userPath: string): string {
  const full = resolve(root, userPath);
  const rel = relative(root, full);
  if (rel.startsWith("..") || isAbsolute(rel)) {
    throw new Error(`Path escapes root: ${userPath}`);
  }
  return full;
}
```

```python
from pathlib import Path

def safe_join(root: Path, user_path: str) -> Path:
    full = (root / user_path).resolve()
    if not full.is_relative_to(root.resolve()):
        raise ValueError(f"Path escapes root: {user_path}")
    return full
```

The TypeScript `safeJoin` throws when the relative path starts with `..` or is absolute. The Python `safe_join` raises `ValueError` when containment fails.